# Practice problems on the browser use tool

These problems concern `browser_toolset_20260801`, the toolset through which Claude operates a browser that the application runs. The executor is the application code that carries out Claude's calls.

**Problem 1.** An executor runs on a remote host and can't read the application's files directly. The optional `file_upload` member is enabled. Which input identifies the files?

*Solution.* `document_ids`. They name files the application has staged for the browser, and the application defines what they mean. It should resolve them only to files staged for the current task, the same scoping that applies to `paths`. The `paths` input suits an executor that can read the application's files, which is also the condition for filling in a download's `path`. A call may carry either input or both.

**Problem 2.** What is wrong with this attempt to defer the toolset for tool search?

```json
{
  "type": "browser_toolset_20260801",
  "configs": { "navigate": { "defer_loading": true } }
}
```

*Solution.* The other 26 default members keep `defer_loading` at `false`, and all enabled members must resolve to the same value. With the four optional members left disabled, all 27 default members need the setting.

**Problem 3.** A request declares browser use and computer use together. May a coordinate taken from a desktop screenshot be replayed as a browser click?

*Solution.* No. The tools operate independently: the browser measures in viewport pixels and the computer tool in desktop screenshot pixels. Declaring both is allowed, with any computer use version the model accepts, alongside custom and other Anthropic-provided tools.

**Problem 4.** Can a team give Claude two browsers by listing the toolset entry twice?

*Solution.* No. A request can contain only one browser toolset entry, and no other entry can be named `browser`.